**`context_management.applied_edits` in the beta Messages API**

`applied_edits` is an array inside the `context_management` field of a response from Claude Platform's beta Messages API (`POST /v1/messages`). It lists the context management edits that were applied during the request. Every entry has a `type` that identifies the edit, and two values are possible: `"clear_tool_uses_20250919"` and `"clear_thinking_20251015"`. The parent `context_management` field, which holds information about the context management strategies applied to the request, can itself be `null`, so check for that before reading the array.